**I built a state machine that advances on each Claude Managed Agents webhook as it comes in. It broke when a `.deleted` event showed up ahead of `.archived` for the same resource. Aren't events sent in sequence?**

Order isn't guaranteed. Claude Managed Agents webhooks (beta) can deliver events in a different order from the one in which they occurred, and `.deleted` arriving before `.archived` for one resource is a known possibility. Likewise, `session.status_idled` might reach you before `session.outcome_evaluation_ended` even when the outcome was produced first.

Change the state machine so that an event prompts a fetch of the resource named in `data.id`, and set your state from what the API returns. For `.deleted` events there is no object left to fetch, so treat that event as final.